**What a Claude Code plugin skill is, as the example-plugin presents it**

Anthropic's GitHub repository anthropics/claude-plugins-official contains a plugin called example-plugin, and one of its parts is example-skill, stored at `plugins/example-plugin/skills/example-skill/SKILL.md` with version 1.0.0. It is a reference template: its purpose is to demonstrate the structure and format that Claude Code plugin skills use.

The template defines skills by who starts them. It describes skills as model-invoked capabilities, which Claude uses autonomously on the basis of task context. Commands differ in being user-invoked, and agents differ in being spawned by Claude. What a skill contributes, in the template's account, is contextual guidance that Claude incorporates into its responses.

A skill needs very little on disk. The template requires a single file, the main skill definition, named `SKILL.md` and placed in a directory for the skill under `skills/`:

```
skills/
└── skill-name/
    └── SKILL.md          # Main skill definition (required)
```

That file opens with frontmatter, a block of fields between two `---` lines. Four fields are listed. Two are required: `name`, which is the skill identifier, and `description`, which holds the trigger conditions saying when Claude should use the skill. Two are optional: `version`, a semantic version number, and `license`, which carries license information or a reference to it. The frontmatter of example-skill itself sets `name: example-skill`, a description and `version: 1.0.0`, and has no `license` field.